A request that defines three remote Model Context Protocol (MCP) servers needs three toolsets, one naming each server. This follows from two validation rules that the Claude Messages API enforces for its beta MCP connector. No entry of the `mcp_servers` array may go without a toolset or have more than one, and no toolset may point at a server that is absent from that array. The toolsets in question are MCPToolset objects: entries in `tools` with `"type": "mcp_toolset"` that identify their server through `mcp_server_name`.